**Idle compaction notices in Claude Code**

Idle compaction, which replaces a long conversation you've stepped away from with a summary, leaves a notice that differs by surface. In the Claude Code terminal, a line starts with `Compacted while idle, before the prompt cache expired`. In the VS Code chat panel, the notice includes `a summary written while you were away`. The desktop app shows that same notice inside a row whose label includes `Claude Code notice`; switch to the Verbose view mode if the row or its text isn't visible.